Study Population, in the Synopsis of the NIH/FDA clinical trial protocol template used by Anthropic's clinical-trial-protocol skill, specifies sample size, gender, age, demographic group, general health status and geographic location. The next field, Phase, takes 2, 3 or N/A, since phase applies to drugs and biologics. The Description of Sites/Facilities Enrolling Participants briefly describes the planned sites, giving only their general number and whether sites outside the United States are intended.